**Q: Someone mentioned a "unified" Claude that Enterprise admins can manage. What's available to get me up to speed, including on security?**

Enterprise organizations can set up and manage the new unified Claude experience, and three resources cover it. The guide "The unified Claude experience: what admins need to know" is written for your role. For setup and management, use the Help Center article "Set up and manage the new unified Claude experience for your Enterprise organization." On security, read the guide "Claude Cowork and unified Claude security best practices." Claude Academy links all three under "Learn more" on its "Set up and govern Claude" page, where the "Claude Cowork enterprise admin guide" is also listed.